Same printed answer, different code: two versions of the calendar agent in the Claude API tutorial "Build a tool-using agent" produce identical output. One is Ring 3, where the developer writes the agentic loop by hand. The other drops that loop, is about half as long, and keeps every tool's schema next to the function that implements it. The shorter version is Ring 5, built on the tool runner, the SDK abstraction that Python code reaches through the beta method `client.beta.messages.tool_runner()`.